Speed was not always what surprised the eight startups interviewed about using Claude in Slack. Frequently it was Claude turning up something nobody had requested, and at other times it was restraint or an exchange no one expected. Michael Segner and Jacqueline Wibowo drew that conclusion about the "wow moments," and they also offered a next step for undecided teams: ask Claude what it has learned about the org and which use cases it would expand to. Both points appear in "The Claude Tag guide for startups" from Anthropic.